Deciding whether to keep a hand-rolled retry loop, the maintainer of a sports-history chat on the Claude API lists what the loop must handle. It catches a declined request and resends the long, cached conversation to another model.

One item belongs on that list: fallback credit. Prompt caches belong to a single model, so a retry writes the conversation to the fallback model's cache. The credit bills the part that was already cached at the cache read price instead.

Who redeems it depends on who retries. Claude Platform's server-side fallback and client-side fallback both apply the credit for the developer. A retry written by hand must send the token that came with the refusal, which is the declined response. Keeping the loop therefore means reading that token and including it in the retry.